**Targeting the `us` endpoint when disabling Google's settings**

Say a linked Google Cloud project has data retention or data sharing on for a Claude model at the endpoint whose location is `us`, and the platform is preparing for Enterprise Frontier Safeguards (EFS, beta). The request goes to that endpoint's own host, `aiplatform.us.rep.googleapis.com`, with `us` repeated in the path:

```text
https://aiplatform.us.rep.googleapis.com/v1beta1/projects/PROJECT_ID/locations/us/publishers/anthropic/models/MODEL:setPublisherModelConfig
```

Send the headers `Authorization: Bearer $(gcloud auth print-access-token)` and `content-type: application/json`. Another endpoint needs its own host and location in the same `setPublisherModelConfig` URL. Organizations using the Cyber Verification Program ask their account team before changing these settings.